**Q: Need to notice when a Bundle gets detached from a Slack channel. Poll the channel timestamp?**

No, that would miss it. In the Claude Tag API (beta, available to Claude Enterprise organizations only), detaching a Claude Tag Bundle doesn't by itself move the channel's `updated_at`, and attaching one doesn't either. A poller that watches only that field can see the same value before and after the Bundle is removed. Track attachments from the Bundle's side: check where the Bundle is attached and compare the result with your previous check. Keep `updated_at` for a different job, as a signal to read the channel again after a possible setting change made through the API, in claude.ai, or in Slack.